A developer at a freight company has thousands of scanned delivery forms. She needs to know where the signature field and the itemized table sit on each scan, so that her pipeline can cut those areas out and send them to the next step. Her current approach uses hand-drawn templates, which break whenever a carrier changes its layout.

Claude, called through the Claude API, can locate and label regions of an image. It can return bounding boxes (rectangles around an element) or points for tables, form fields, chart elements and UI components. That covers form extraction like hers, along with OCR pipelines, chart parsing, UI element location and other jobs that act on one particular part of a picture.

She sends each scan as an image and asks explicitly for pixel coordinates. The returned values refer to the image after Claude resizes it, so she either pre-resizes the scan or rescales the results.